Greenhouse growers use an agent that adjusts watering schedules in a vendor's web console. The developer wants Claude to see the outcome of a sequence of steps without an extra request, and wonders whether each step needs a picture.

With the browser use tool (`browser_toolset_20260801`) on the Claude API, it doesn't. Claude, running here as `claude-sonnet-5-6`, typically closes a batch of calls with an observation call: `screenshot`, `read_page` or `get_page_text`. To save a round trip, the application can also volunteer an observation, such as a fresh screenshot or accessibility tree, as an extra content block on the batch's last result.

One placement rule applies. A tab-management result (`new_tab`, `switch_tab`, `close_tab`, `list_tabs`) must be exactly one `browser_state` block. If a batch runs `left_click` and then `switch_tab`, the extra block goes on the `left_click` result, the last one that isn't tab management.